Victor, a copywriter, brainstormed taglines on Friday in a chat he opened with the ghost icon. On Monday, after restarting the app, he can't find it and asks IT to restore it.

That isn't possible. It was an incognito chat in Claude Desktop on third-party platforms (3P), available in version 20.10192.0 or later, and deleted incognito chats can't be recovered. The app removes one from the device in these cases:

* The app quits or restarts.
* The user signs out.
* The user starts the app again after a crash.
* The app stays open and nobody has used the chat for 30 days, or for the number of days in `chatSessionRetentionDays` if the administrator set that key.

For work he wants to revisit, Victor uses a regular conversation. An organization that must keep users' conversations leaves `incognitoChatsEnabled` unset.